A six-digit code completes email sign-in to the Claude Duet desktop app. It appears on the page that opens after clicking "Sign in" in the emailed message, and it has to be typed into the app. Email is one of three ways into Claude Duet for Mac, alongside Google and an organization's single sign-on. Whichever is chosen, the minimum age is 18, and macOS may first show a request to share the user's age range.